The new Claude experience combines chat and Claude Cowork. It is rolling out to Pro, Max, and Ultra plans. On Team plans, where it is in beta, and on Enterprise plans, it is available where Chat and Cowork unified is turned on. A user can tell from the message box: if it no longer shows "Chat" and "Cowork" options, that user has the new experience, and some steps for features such as computer use may look different.